**Fine-grained tool streaming header fails with the computer use toolset**

*I moved to `computer_toolset_20260801` for Claude Haiku 5.5 and still get a 400. We send `fine-grained-tool-streaming-2025-05-14` on every call. Related?*

Yes. A request that carries the `fine-grained-tool-streaming-2025-05-14` beta header and also has a toolset entry, such as `{"type": "computer_toolset_20260801"}`, returns a 400 error. Remove the header from those requests.

You can keep fine-grained streaming by configuring it per tool. Add this field to each user-defined tool, meaning a tool that you define yourself, that needs it:

```json
"eager_input_streaming": true
```

User-defined tools that don't need fine-grained streaming can be left without the field.